A revision prompt is the second request in a two-step chain with Claude: the first request generates an article, and the revision prompt asks Claude to correct it. For technical article writing, it can read:

```
Revise the article provided below. Follow these steps to rewrite the article: 1. Identify any location where the text identifies the author as an AI and remove them 2. Find and remove all emojis 3. Locate any cringey writing and replace it with text that would be written by a technical writer
```

Each numbered step targets one kind of problem that the first draft may contain.